**Couldn't MCP have just made the handshake optional and let clients pick?**

The authors of SEP-2575, the Model Context Protocol proposal created 2025-06-18, considered exactly that. A client would either perform the stateful initialization handshake to get a persistent session, or skip it and send self-contained requests. They rejected the idea because two parallel interaction models would greatly increase the complexity of the protocol and of every implementation. Clients and servers would each have to build, test and maintain two separate logic paths, leaving more surface area for bugs. It would also break the design principle of having one clear, obvious way to perform a core function. SEP-2575 is preserved as a historical record; the current MCP specification defines today's requirements.